The eval's runner, the program that executes a project's quality tests, is the home for any timing code added while measuring Claude API latency. One other placement is allowed: where the application has no logging of its own, the timing code can sit behind a flag. Settings that are only being measured follow the same pattern and stay in a test runner or behind a flag.